A security reviewer at a university is asked to approve a change: the Claude apps gateway will stop looking up destinations and leave that to the campus proxy. He wants to know which blocking rules the proxy must take over.

The change is proxy-only egress (v2.1.277 or later), in which the gateway hands hostnames to the forward proxy unresolved. While it is active, the gateway doesn't check the address a proxied hostname resolves to. The proxy must therefore refuse these destinations:

- cloud metadata endpoints such as `169.254.169.254` and `metadata.google.internal`
- link-local addresses
- the proxy host's own loopback
- the unspecified address, `0.0.0.0`

Each needs refusing in two ways: by name and by resolved address. A rule covering only the name is incomplete, so the reviewer asks for both before he approves the change.